**Questions and answers: sending a photo through the Message Batches API in Python**

The Message Batches API runs Messages requests asynchronously. The answers below use the beta methods of the Anthropic Python SDK, with `client = anthropic.Anthropic()`.

*What does a batch entry look like?* It is an object with a `custom_id`, here `"image-analysis"`, and a `params` object containing `model`, `max_tokens`, `messages` and, if wanted, `system`.

*How does a local JPEG become request data?* Read it as binary, base64-encode the bytes and decode the result to a UTF-8 string.

*Where does the image go?* It is a content block in the user message, followed by a text block that asks the question.

```python
import base64

with open("photo.jpg", "rb") as image_file:
    binary_data = image_file.read()
data = base64.b64encode(binary_data).decode("utf-8")

response = client.beta.messages.batches.create(requests=[{
    "custom_id": "image-analysis",
    "params": {
        "model": "claude-sonnet-5-5",
        "max_tokens": 1024,
        "messages": [{"role": "user", "content": [
            {"type": "image",
             "source": {"type": "base64", "media_type": "image/jpeg", "data": data}},
            {"type": "text", "text": "What time of day does it appear to be?"},
        ]}],
    },
}])
```

*How are waiting and reading connected?* The Claude Cookbook example (October 8, 2024) chains a polling helper to a result handler:

```python
import time

def monitor_batch(batch_id, polling_interval=5):
    while True:
        batch_update = client.beta.messages.batches.retrieve(batch_id)
        if batch_update.processing_status == "ended":
            return batch_update
        time.sleep(polling_interval)

def process_results(batch_id):
    for result in client.beta.messages.batches.results(batch_id):
        print(result.custom_id, result.result.type)

batch_status = monitor_batch(response.id)
if batch_status.processing_status == "ended":
    process_results(batch_status.id)
```

*What did a finished batch show?* In that example's recorded output, the batch ID began with `msgbatch_`, and the ended batch listed a `results_url` shaped like `https://api.anthropic.com/v1/messages/batches/{batch_id}/results`.